Two headers go on a cURL request for a Claude Enterprise organization's engagement and adoption data. The `x-api-key` header holds the Analytics API key created in claude.ai, and `anthropic-version` is included alongside it. The URL begins with `https://api.anthropic.com/v1/organizations/analytics/`, the base path for endpoints of the Claude Enterprise Analytics API.